**Q: I'm new to the Claude API's organization analytics. Is there a way to see what my organization spent in dollars over a span of dates, and is that endpoint a current one?**

Yes. The beta organization analytics part of the Claude API has a Cost Report resource, and its operation "Get Cost Over Time" reports cost in US dollars (USD) over time across a date range. You call it with an HTTP GET request on this path:

```
GET /v1/organizations/analytics/cost_report
```

On your second question, Anthropic's API reference tags this operation as Legacy. Its description reads: "[Legacy] Get cost in USD over time across a date range." The endpoint is therefore documented under the beta API and carries the Legacy label as well.